An analyst preparing slides for a leadership meeting needs a real example showing that employees outside engineering will pick up an internal AI tool. Her executives assume that only technical staff would bother.

Anthropic's article "Building AI agents for financial services," published on October 30, 2025, reported such a case at Block. The company's internal AI agent reached 4,000 active users out of 10,000 employees. Those users spanned 15 different job profiles in sales, design, product, customer success and operations. The article also reported that adoption doubled in one month and that user engagement increased 40-50% weekly as employees found new ways to use the agent. Anthropic gave the example to support its advice to frame internal adoption around enhancement rather than replacement. On her slide, the analyst should date these figures to the October 2025 article.